**Version mismatch or expired token in the Zoom Meeting SDK**

Downloading the latest SDK is what the Zoom plugin's Windows Meeting SDK troubleshooting guide (anthropics/knowledge-work-plugins, v6.7.2.26830) recommends whether the client version is too low or too high. A version below the required minimum is reported as code 102011, and one above the allowed maximum as code 102012. An expired conference token is a different problem with a different remedy, namely obtaining a new token, and its code is 102014.